**Why keep two terminals for the self-hosted Claude Managed Agents Compose quickstart? One seems simpler.**

The `ant` terminal holds a variable that breaks the server. To aim the `ant` CLI at your own server, you export `ANTHROPIC_BASE_URL=http://127.0.0.1:8400`. If `docker compose up` runs in that same terminal, Compose hands the value to the server, which then sends its requests to itself when it should be calling the Claude API. You see a readiness check that stays `degraded`, or every turn failing. To recover, switch to a terminal where `ANTHROPIC_BASE_URL` isn't set and run:

```bash
docker compose up -d
```

If you never ran `docker compose up` with that variable set, the cause is something else, and `docker compose logs -f cma-server` shows what failed.